Growing the workspace disk in Claude Desktop costs users none of their files, but the growth waits for a start of the virtual machine (VM) at which the device has 5 GB or more free. An administrator of a third-party (3P) deployment triggers it by raising `workspaceVmDiskSizeGB`. To halt further enlargement, keep that key and give it the value 10. Deleting it from the configuration is not equivalent, because space reclaiming is then turned off too.

```json
{ "workspaceVmDiskSizeGB": 10 }
```